Before a product launch, Marisol tries to give her startup's customer-chat workspace extra headroom by entering a per-minute request figure twice as high as the company's overall allowance. The call succeeds, yet hours later throughput still tops out at the old number. This is how the Claude API's Set Workspace Rate Limits endpoint, `POST /v1/organizations/workspaces/{workspace_id}/rate_limits/{rate_limit_id}`, handles such a value. A workspace override above the organization's own limit is stored, but the organization limit still applies, so the lower of the two is enforced.

If the organization allows 1,000 requests per minute and Marisol sends the body below, the workspace is held to 1,000:

```json
{"limits": [{"type": "requests_per_minute", "value": 2000}]}
```

A workspace override is the enforced figure only when it sits below the organization's limit.